# Access Control in Claude Enterprise

Claude Enterprise is Anthropic's offering for deploying Claude to a workforce. It gives employees access to Chat, Claude Cowork, Claude Code, and the company's connectors. Anthropic describes controls over that access at several layers: who a user is, what the user may use, which outside systems Claude may reach, and which networks are involved.

The first layer is identity. Claude Enterprise includes single sign-on (SSO) and domain capture. For provisioning accounts, it supports directory sync through SCIM as well as JIT (just-in-time) provisioning. Role-based access control completes the set of identity and access features.

Administrators then turn identity into permission. They define groups, roles, and capabilities, and those definitions govern exactly which people can use which products and which connectors.

Connectors link Claude to systems such as Gmail, Google Drive, and Slack so that it has context from across a company's stack, and they have their own governance. Admins approve which connectors are available across the whole organization, and they set permissions tool by tool. A connector also respects the permissions that a user already holds in the underlying system.

The last layer is the network. Claude Enterprise provides IP allowlisting and network-level access control. Anthropic states that network-level access control prevents people on enterprise networks from reaching personal or non-corporate Claude instances.